# Decision Guide: Loading and Opening Replay Theater

Replay Theater is a Claude Code mod that replays the file edits from Claude's last turn in a pane. Using it involves three choices.

**One session or an install?** All of these commands run from the `claude-code/mods` folder of a clone of anthropics/claude-code-playground. The plugin can be checked first with `claude plugin validate ./replay-theater`.

- To try it for one session only:

  ```bash
  claude --plugin-dir ./replay-theater
  ```

- To install it, add the folder as a local marketplace and then install the mod:

  ```bash
  claude plugin marketplace add ./
  claude plugin install replay-theater@claude-code-playground-mods --scope user
  ```

**The command or the band?** After a turn ends, there are two routes to the replay.

- Typing `/replay` and pressing Enter uses the slash command.
- Pressing `ctrl+x` then `Tab` focuses the band above the prompt, where `r`, or Enter on the Replay button, opens the replay.

The button route includes a short pause. In Claude Code mods, a pane takes the keyboard only while nothing else holds it, and the band holds the keys when its Replay button is pressed. The mod therefore hides the band and waits briefly before opening the pane.

**Review now or later?** A replay lasts until the next turn that edits files. A turn with no edits, such as one where Claude only answers a question, leaves the previous replay in place. If the next request will change files, review the current replay first. The replay also lives in memory for the current session only, so restarting Claude Code or reloading the plugin loses it.